**I switched Claude Code builds and expected the "connect the extension" browser tab to pop up again. It didn't. Doesn't that tab open whenever the Chrome setup gets rewritten?**

No, it appears only once. Claude Code opens the tab that prompts you to connect the Claude in Chrome extension only on the first install of the native messaging host configuration file, which is the file Claude Code installs when you first enable Chrome integration and which Chrome reads at startup. A later session may rewrite that file, for example after you switch builds or config directories, and Claude Code doesn't reopen the tab when that happens. If the extension isn't detected after your switch, run `/chrome` and select "Reconnect extension".